**`CLIConnectionError: Not connected` (Claude Agent SDK, Python)**

`Not connected. Call connect() first.` is the `CLIConnectionError` message that the Python Claude Agent SDK raises when a `ClaudeSDKClient` method is called before the client has connected or after it has disconnected. One fix is to call `await client.connect()` ahead of any other client method. The other is to open the client as an async context manager, which connects on entry:

```python
async with ClaudeSDKClient() as client:
    ...  # the client is connected here
```